Three pieces of information are needed to fill in the **Microsoft 365** card on the Claude for Government Config page: the **Directory (tenant) ID**, the **Application (client) ID**, and the Microsoft cloud that hosts the tenant. The two IDs appear on the **Overview** page of an application that a Microsoft Entra ID administrator registers in the agency's tenant beforehand. An organization owner or tenant administrator then enters them, which configures the Microsoft 365 connector for Claude Desktop.